To learn from Claude where geothermal energy is used, a person can write, "Identify three countries that use geothermal energy. Include generation stats for each." This improves on a conversational question such as "I was reading about renewable energy and geothermal energy sounds neat. What countries use it?" The rewrite opens with an action verb and gives an instruction instead of asking, which is the prompting principle called being "direct."